# Decision guide: Opus or Sonnet as the primary model on Agent Platform

This guide is for people running Claude Code through Google Cloud's Agent Platform, formerly Vertex AI, who need to decide which model they pay for.

**If you set nothing.** Claude Code picks `claude-opus-5-6` as the primary model and `claude-sonnet-5-6` as the small/fast model, the one used for background tasks such as session titles. (Before Claude Code v2.1.332, Sonnet 4.5 filled the small/fast role and was the target of the `sonnet` alias.) Opus models cost more per token than Sonnet models, so leaving the primary model unpinned means billing at the Opus rate.

**If you want Sonnet 5 as the primary model.** Put its full model ID in `ANTHROPIC_MODEL`:

```bash
export ANTHROPIC_MODEL='claude-sonnet-5'
```

**If you already steer the default with a Sonnet pin.** A deployment that sets `ANTHROPIC_DEFAULT_SONNET_MODEL` and leaves `ANTHROPIC_DEFAULT_OPUS_MODEL` unset keeps that Sonnet model as its default. The exception is when `enforceAvailableModels` is on. That setting limits the startup model checks to models permitted by the `availableModels` list.

**If you want a chosen Opus version together with a Haiku model.** Set the primary model and the Haiku model side by side:

```bash
export ANTHROPIC_MODEL='claude-opus-4-8'
export ANTHROPIC_DEFAULT_HAIKU_MODEL='claude-haiku-4-5@20251001'
```

The PowerShell equivalent is:

```powershell
$env:ANTHROPIC_MODEL = "claude-opus-4-8"
$env:ANTHROPIC_DEFAULT_HAIKU_MODEL = "claude-haiku-4-5@20251001"
```